Arca Life Sciences, listed in the Claude marketplace as Arca FDA, Trials & PubMed, is a read-only search. It looks through the records that Arca mirrors, meaning the copies Arca keeps of public data, and its listing states that this is not complete coverage of every database. The filters available differ from one data source to another, and when metadata is missing, that gap is reported.